# Identifier Map: Which Value Feeds Which Field

Much of the wiring in Claude Managed Agents consists of carrying a value from one place to another. This reference lists four such links for the TypeScript SDK's `client.beta` calls.

| Value | Comes from | Goes into |
|---|---|---|
| `"my-tools"` | `name` in `mcp_servers` | `mcp_server_name` in `tools` |
| `file.id` | `files.upload` | `file_id` in `resources` |
| `session.id` | `sessions.create` | `scope_id` in `files.list` |
| `f.id` | `files.list` | `files.download` and the output path |

**Server name to toolset.** Both MCP entries sit in `client.beta.agents.create`, and they must match. The server entry includes no auth, since auth is kept in a vault.

```typescript
mcp_servers: [
  { type: "url", name: "my-tools", url: "https://my-mcp-server.example.com/sse" },
],
tools: [{ type: "mcp_toolset", mcp_server_name: "my-tools" }],
```

**Uploaded file to session.** A local file reaches a session in two moves, upload and then mount.

```typescript
const file = await client.beta.files.upload({
  file: fs.createReadStream("data.csv"),
});
// in client.beta.sessions.create:
// resources: [{ type: "file", file_id: file.id, mount_path: "/data.csv" }]
```

**Session to listing.** Whatever the agent wrote to `/mnt/session/outputs/` is found by scoping the list to the session and passing the beta flag. Mounted files show up in the same list, so entries that are not `downloadable` are skipped.

**Listed file to disk.** The download call yields a response; convert its `arrayBuffer()` result to a `Buffer` and write that. The path uses the file ID because `f.filename` is untrusted.

```typescript
const outDir = `session_files/${session.id}`;
fs.mkdirSync(outDir, { recursive: true });

const files = await client.beta.files.list({
  scope_id: session.id,
  betas: ["managed-agents-2026-04-01"],
});
for (const f of files.data) {
  if (!f.downloadable) continue;
  const resp = await client.beta.files.download(f.id);
  const buffer = Buffer.from(await resp.arrayBuffer());
  const outPath = `${outDir}/${f.id}`;
  fs.writeFileSync(outPath, buffer);
}
```